**Q: Sign-out returns 400 for one ID and 404 for another. What's the difference?**

On the Claude Enterprise Admin API endpoint `POST /v1/organizations/users/{user_id}/sign_out` (beta), 404 means that your organization has no member with that ID. An `id` that doesn't begin with `user_` is rejected with 400 instead.

A missing beta value also causes 400. Every request needs this header, and the error message names the value when it's absent:

```
anthropic-beta: admin-user-sign-out-2026-10-08
```

The SDK and the `ant` CLI add it for you. Since only one of your IDs gets 400, check its prefix first. For the 404, look the person up with `GET /v1/organizations/users` and use the `id` returned there.